# Retrieval-augmented generation with Claude

Retrieval-augmented generation (RAG) finds passages relevant to a question and gives them to the model along with that question. Documents are split into pieces called chunks, and each chunk is embedded, meaning converted into a vector that can be searched by meaning. The Claude Cookbook treats the subject in several 2024 recipes.

The general recipe is "Retrieval augmented generation" from July 2024. It builds a RAG system with Claude and optimizes it with two techniques, summary indexing and reranking. "Enhancing RAG with contextual retrieval" followed in September 2024. Contextual retrieval adds context to each chunk before the chunk is embedded, which improves RAG accuracy.

That September recipe relies on prompt caching, a Claude API feature with its own entry, "Prompt caching through the Claude API" (August 2024). Caching lets prompt context be stored and reused, which saves cost and speeds up responses.

Developers who already work with a third-party tool can start from the integration recipes of February and March 2024. These pair Claude with the Pinecone vector database, with MongoDB, with LangChain v1 agents and with LlamaIndex. Two LlamaIndex engines have separate jobs. `RouterQueryEngine` sends a query to one index or another, while `SubQuestionQueryEngine` breaks a complex query into sub-questions across multiple documents.

Retrieval supplies the material for an answer, and citations let a reader check it. The "Citations" recipe (March 2024) has Claude give detailed source citations when it answers document-based questions, so that each answer can be verified.